The datapack-builder skill belongs to the Investment Banking plugin in Anthropic's GitHub repository anthropics/financial-services. It is a set of written instructions for Claude that produces standardized financial data packs for private equity, investment banking and asset management. Its inputs can be CIMs (Confidential Information Memorandums), offering memorandums, SEC filings, web search or MCP servers. From these it extracts financial data, normalizes it and standardizes it. The finished product is an Excel workbook ready for investment committee review, with consistent structure, proper formatting and documented assumptions.